**Issuer, service account, workspace... which piece does my GitHub Actions workflow actually authenticate with?**

It authenticates with the federation rule. In the Anthropic Terraform provider, an `anthropic_federation_rule` ties the other pieces together. These arguments sit beside its `name` and `match`:

```hcl
issuer_id   = anthropic_federation_issuer.github.id
oauth_scope = "workspace:developer"
target = {
  service_account = { service_account_id = anthropic_service_account.ci.id }
}
workspace_id = anthropic_workspace.research.id
```

When a workflow run matches the rule, it exchanges its OIDC token for a short-lived Claude API access token that acts as the service account in that workspace. To get the rule's ID out of Terraform for the workflow, expose it as an output. For a rule labeled `deploy`:

```hcl
output "federation_rule_id" {
  value = anthropic_federation_rule.deploy.id
}
```